**I'm building a small dashboard for our Managed Agents on Amazon Bedrock and want to show sessions that are either running or idle. Do I need two calls?**

One call covers it. The beta Amazon Bedrock List Sessions endpoint, `GET /anthropic/v1/sessions`, filters by session status through the `statuses[]` query parameter. It accepts four values: `rescheduling`, `running`, `idle` and `terminated`. Repeating the parameter matches sessions in any of the statuses you list:

```
GET /anthropic/v1/sessions?statuses[]=running&statuses[]=idle
```

Every session in the response reports its current state in the `status` field, which uses the same four values, so the dashboard can group the results afterward.